Teams differ in whether they make small frequent commits or batch larger changes, frontend work differs from backend API work, senior developers may use Claude for architecture review while junior developers focus on implementation help, and code review, testing and deployment processes all influence usage. An organization should therefore set its own definition of productivity: Claude Code supplies measurement tools, but reading the results depends on team goals and workflows. This caution comes from the Claude Code ROI guide, which states that its own numbers and examples rest on hypothetical scenarios and limited sample data.